`disabled` and `budget_tokens` are both rejected in the `thinking` parameter when a Claude API request targets Claude Opus 5.6, Claude Sonnet 5.6 or Claude Opus 5.5. Either one returns a 400 error, because these three models accept no thinking setting other than adaptive. A valid request sends the adaptive setting, as in this Python SDK argument, or omits `thinking`, which also gives adaptive thinking on these models.

```python
thinking={"type": "adaptive"}
```